`discover_data_assets` and `discover_business_glossary` are two tools of Collibra's MCP server, which is offered through the Collibra plugin in the Claude marketplace. The server connects AI assistants to an enterprise data intelligence platform. According to the listing, it lets users discover and search two kinds of content using natural language: data assets and business glossary terms.